Opus 4.8 was the model that Vercel singled out as very good at matching intent to skills, meaning that it picks the skill that fits a user's request. Andrew Qu, Vercel's Chief of Software, reported this while discussing d0, the internal data science agent that runs on about 100 skills. He said Vercel had not yet reached a point where skills collide and one has to be removed, though he was sure it would get there eventually.